`AWS_BEARER_TOKEN_BEDROCK` must be unset before you run the Anthropic Terraform provider with `platform = "bedrock"`. Claude Managed Agents doesn't accept an Amazon Bedrock API key, so the provider stops when it finds this variable set. For Claude Managed Agents on Amazon Bedrock, requests are signed with AWS credentials from the default AWS credential provider chain or from the profile in `aws_profile`.